**Sizing a cluster for an MCP tunnel in Claude Enterprise**

Room for two pods is not enough for a Kubernetes deployment of an MCP tunnel, even though only two run. A rollout adds a third, so the cluster must fit three pods that request 1 GiB of memory and 1 CPU apiece. On the tooling side, the engineer needs OpenSSL 3, cosign at version 3 or newer, Helm at version 3.19 or newer, and `kubectl`. Together these are the deployment prerequisites for the Claude Enterprise tunnel stack.